**Companion plugins that can be removed independently**

A Claude Code plugin can bring other plugins along at install time while leaving each of them free to be disabled or uninstalled by itself. Version 2.1.331 made this possible, and it also made the plugin auto-update notice distinguish between updated plugins and those freshly installed as dependencies. The manifest field for declaring such companions is `optionalDependencies`.